**Decision guide: which vertical plugins to install from Claude for Financial Services**

Vertical plugins in Anthropic's anthropics/financial-services repository bundle skills, slash commands and data connectors by line of financial work. The choice starts in the same place for every team.

**Install financial-analysis first.** It is the core plugin. It carries the shared modeling skills (comps, DCF, LBO, 3-statement, deck QC and Excel audit) together with all the data connectors. After that, add verticals according to the workflows you need.

- **If you prepare and run deals,** add investment-banking. It brings CIMs (Confidential Information Memorandums), teasers, process letters, buyer lists, merger models and deal tracking.
- **If you publish research on companies,** add equity-research for earnings notes, initiations, model updates, and thesis and catalyst tracking.
- **If you invest in private companies,** add private-equity, which covers sourcing, screening, diligence checklists, IC memos and portfolio monitoring.
- **If you keep a fund's books,** add fund-admin for GL recon, break tracing, accruals, roll-forwards, variance commentary and NAV tie-out.
- **If you handle KYC,** add operations, which parses KYC documents and performs rules-grid evaluation.
- **If you advise clients,** add claude-for-financial-advisors. It handles meeting prep and follow-up, compliance pre-check, prospect intake, rebalance review, and alts and estate briefs, using live data from the advisor's CRM, portfolio, planning and estate platforms.
- **If you work on LSEG data,** add the partner plugin lseg for bond RV, swap curves, FX carry, options vol and macro-rates monitoring.
- **If you work on S&P Capital IQ,** add the partner plugin sp-global for tear sheets, earnings previews and funding digests.

The repository states that nothing in it constitutes investment, legal, tax or accounting advice, and that users are responsible for verifying outputs.